# Migration plan: taking organization resources off API keys in Terraform

**Starting point.** A configuration for the Anthropic Terraform provider on the Claude API manages `anthropic_workspace`, `anthropic_workspace_member` and `anthropic_telemetry_destination` with an Admin API key. The team wants to add `anthropic_service_account` and `anthropic_federation_rule`.

**Why the Admin API key runs out.** The provider accepts it for workspaces, workspace members, external keys, OpenTelemetry destinations and organization user data sources. Even there, changing members, external keys or destinations is a job for an `org:admin` token. The new resources are closed to it: service accounts, workspace service accounts, federation issuers, federation rules and federation rule workspaces all need an `org:admin` token. It can't manage Managed Agents resources either.

**Option rejected: a service account key scoped to the organization.** Such a key manages workspaces only if its service account has the admin organization role (for an organization-scoped personal key, the user needs it). It can't manage service accounts or federation resources, and member, external key and destination changes still call for an `org:admin` credential. One failure is easy to miss. When an apply replaces a destination's credentials and the API refuses the key, the destination holds on to its old credentials, and exports end as soon as the observability platform revokes those.

**Option chosen.** CI uses a federation profile whose rule has `org:admin`, and engineers at a terminal use a login made with `--scope org:admin`.

**Steps.**

1. Set up the `org:admin` federation rule in the Claude Console. Managing a rule that grants that scope is one of the changes that need the Console even for an `org:admin` holder.
2. Point the provider block at the new credential and run `terraform plan`.
3. Add the service account and the remaining federation resources.
4. Keep a runbook entry for the Console-only changes.